A connector tool listed as `{prefix}_{32-hex}` in a role's permissions has had its name encoded by the server, and the published name cannot be recovered from that value. The form is stable and joins a shortened, readable prefix of the name to a hash. Encoding happens when the published name collides with a reserved form or uses characters outside `[a-zA-Z0-9_-]`. In the Anthropic Terraform provider (public beta), the affected field is `connector_tool.tool_name` in the `anthropic_beta_rbac_role_permissions` data source.